**Q: Spreadsheet example for the Claude Agent SDK?**

Yes, the Excel Demo. It is one of the demo applications in Anthropic's `anthropics/claude-agent-sdk-demos` repository, and it demonstrates working with spreadsheets and Excel files using Claude. Its directory is named `excel-demo`:

```bash
git clone https://github.com/anthropics/claude-agent-sdk-demos.git
cd claude-agent-sdk-demos
cd excel-demo
```

That folder carries its own README with setup and usage instructions. You'll need Bun (or Node.js 18+) and an Anthropic API key to run it. Keep it on your own machine, since the demos in this repository are for local development only and shouldn't be deployed to production or used at scale.